**Q: HTTP vs ws for a plugin's MCP server: what's the difference?**

They differ in transport and purpose, and they share an authentication style. According to the quick reference in the plugin-dev plugin's mcp-integration skill for Claude Code, the HTTP type of Model Context Protocol (MCP) server uses REST transport and is best for API backends and token auth. The ws type uses WebSocket transport and is best for real-time and streaming work. Both are listed as authenticating with tokens. For the HTTP type, the skill shows the token supplied in a header from an environment variable:

```json
{
  "type": "http",
  "url": "https://api.example.com",
  "headers": {
    "Authorization": "Bearer ${API_TOKEN}"
  }
}
```